Claude Fable 5 and Claude Sonnet 5 were added together to the supported models of one Claude Platform research preview, in a release note dated July 10, 2026. Anyone tracing when either model became usable with that feature can point to this date. The research preview in question was Dreams.